Two resolutions, and only two, are allowed when information that would change a proposal's price is missing: ask the owner, or assume in writing. No third path exists, so a missing detail cannot be filled with an unstated guess. These missing items are called gaps, and the two-way rule for handling them is set out in the discovery extraction reference of the proposal-builder skill, one of the skills in Anthropic's Small Business plugin.